Dev, a financial analyst, would like a file of his claude.ai history that he can load into Claude Desktop on third-party (3P). He searches claude.ai's settings and can't find anywhere to download it.

The file comes from claude.ai's data export. On claude.ai, Dev opens **Settings > Privacy > Export data** and clicks **Export**. If **Export data** isn't listed there, he needs to ask a workspace owner to enable member data export, which is off by default on Team and Enterprise workspaces. The owner turns on **Allow members to export their own data** under **Organization settings > Data and privacy**. That toggle can't be turned on in a HIPAA-ready organization. Once Dev has the export, he selects it with **Choose file…** in step 1 of the **Import from Claude** wizard.